**Our product has Claude Opus 5 write a handoff summary to disk after each job. They've ballooned: recap sections, boilerplate, the lot. Fixable by prompt?**

Yes. Files that Claude Opus 5 writes to disk, including summaries, reports, and Markdown documents, are often longer than those from prior models. This is separate from how wordy its chat replies are, so give documents their own length instruction:

```text
Match the length of written documents to what the task needs: cover the substance, but do not pad with filler sections, redundant summaries, or boilerplate.
```

Any product that ships Claude-authored documents should include explicit length calibration like this. The wording still asks for full coverage of the substance and targets only the padding.